**What were the toughest jobs Block gave Claude Fable?**

Bradley Axen, Block's Head of AI Capabilities, named two when Anthropic interviewed him in October 2026. One was large-scale migrations of multiple thousands of pull requests, where Claude Fable 5 orchestrated the whole system doing the work. The other was keeping a large codebase, somewhere around a million lines, from growing tech debt every day. Axen explained that Block was shipping more PRs than ever before, so its systems accumulated tech debt faster than ever, and a matching speedup in maintenance had been missing. He said that was finally happening: Block had agents making daily or weekly passes across a whole codebase, asking, "How's it going in here? What do we need to clean up and consolidate?"